**Q: Our security team is small and nobody watches dashboards overnight. Can an outside provider monitor Claude usage and actually respond for us?**

Look at eSentire Atlas, which integrates with the Claude Compliance API to deliver 24/7 managed detection and response for Claude usage. eSentire ingests activity events and conversation content, correlates them with endpoint, identity, and cloud telemetry, and then investigates and responds to threats and policy violations on customers' behalf.

The Compliance API, which supplies Claude data to security platforms, is available to Claude Enterprise plans and Claude Platform customers. One limit matters here: conversation content (prompts and model responses) comes through the API for Claude Enterprise but not for Claude Platform, where only activity feed events are available. On Claude Enterprise, the Primary Owner must enable the API before you connect a platform.